**Our LBO template is already half built, and the formulas in it work. I assume Claude with the lbo-model skill wipes them and rewrites everything for consistency?**

No. Anthropic's lbo-model skill acknowledges that some leveraged buyout (LBO) templates arrive partially filled, and it tells Claude not to overwrite working formulas unless it is specifically asked to. If you do want one replaced, say so explicitly. The skill also has Claude respect the visual cues in your template. Templates often use color coding, borders or shading to show which cells take typed inputs and which need formulas, and Claude is instructed to follow those conventions when it completes the remaining cells.